The deepgram/agents repository is a shared repository where Deepgram keeps reusable solutions for working with Claude. When a solution can be reused, it becomes a SKILL.md file there, and the whole company can use and improve it. Non-coding work at Deepgram runs the same way, with Slack messages turning into Asana tickets or incident investigations.